To record what a "Claude Code Report" should look like for a sample run, the anthropics/claude-code-action repository keeps an expected Markdown output as a test fixture. In that invented run, a debug print statement is removed from a Python file and a review comment is posted to PR #123. The file paths, repository, pull request, token counts, cost and duration are all placeholder values rather than real measurements. The fixture lives at `test/fixtures/sample-turns-expected-output.md`.